**Protecting tool results an agent still needs**

An agent moved to Claude Opus 5.6 can lose tool results before it has stored them. The advance warning given to Claude 5.5 and earlier models is absent on Claude Opus 5.6 when context editing (beta) clears those results. First check whether the agent preserves important output soon enough, with the memory tool being one way to do it. Where it doesn't, identify which tools return that output and name them in context editing's `exclude_tools` option.